Rahul, a release engineer at a video-tools company, copied his login command from an older project. His new domain's published key line contains `k=ecdsap384`, the file is reachable, and verification still fails. His command never says which kind of key it uses.

That omission is the cause. The `mcp-publisher` CLI, which authenticates publishers to the official MCP Registry (in preview), has an `--algorithm` flag whose default is `ed25519`. The flag has to agree with the `k=` field of the proof record, the `v=MCPv1; k=...; p=...` line on the domain. Left at its default, it disagrees with an `ecdsap384` record, and the Registry rejects the login.

Rahul adds this to his existing `mcp-publisher login http` command, and the same applies to `login dns`:

```bash
--algorithm ecdsap384
```

Afterward, the `k=` and `p=` values in the printed `Expected proof record:` line should match the published record.